The campaign-plan skill, run with `/campaign-plan`, belongs to the marketing plugin in Anthropic's knowledge-work-plugins repository and generates marketing campaign briefs. It defines a campaign's audience along four dimensions. Demographics cover role or title, seniority, company size and industry. Psychographics cover motivations, pain points, goals and objections. The behavioral dimension records where people consume content, how they buy and what they have engaged with before. Buying stage asks whether they are unaware of the problem, researching solutions, or ready to buy.